**Q: When do we first tell staff about Claude Cowork, and who sends it?**

Send the pre-launch communication two weeks before launch, and have it come from leadership. The message should explain what Claude Cowork is, why the organization is adopting it, and what users can expect. It should emphasize that Claude Cowork is for delegating real work to Claude and is not just chat.

At the same two-week mark, share the training schedule and point users to self-service resources. Tell each person who their department champion is, meaning the enthusiastic adopter on their team who was equipped early to help colleagues. Staging communication this way lets users know what is coming, why it matters, and where to go for help.